**Automation mode in Claude Code Action v1.0**

Automation mode is one of the modes that Claude Code Action v1.0 selects on its own, with no `mode` input to configure. The action enters it whenever a `prompt` input is provided. In this mode it executes immediately and does not wait for anyone to mention @claude. The migration guide describes it as "Perfect for scheduled tasks, PR automation, etc."

```yaml
- uses: anthropics/claude-code-action@v1
  with:
    prompt: |
      REPO: ${{ github.repository }}
      PR NUMBER: ${{ github.event.pull_request.number }}

      Review this PR for security issues
    anthropic_api_key: ${{ secrets.ANTHROPIC_API_KEY }}
```